**Delegates hold still while their definitions change**

A documentation agent's definition can be revised several times without affecting a lead agent that listed it earlier. Nor does an update to the lead shift anything, provided the update doesn't send the list. Claude Managed Agents (beta) behaves this way because it takes a snapshot of the lead's configuration at create or update time and fixes each referenced agent at the version resolved then. The behavior is called pinning, and it holds for `subagents.predefined_agents` (agents the lead delegates to) as well as `workflows.predefined_agents` (agents a workflow can use).